**Questions and answers: effort-only and turn-scoped system messages in the Claude Messages API**

On supported models, `messages` can hold `role: "system"` entries. Two variants have rules of their own.

**What is an effort-only message?**
It has empty content and sets only the effort level. Nothing is rendered at its position.

**Can a system message ever be the first entry?**
An effort-only one can. A message with content cannot, and opening instructions belong in the top-level `system` field.

**May an effort-only message be slipped into older history?**
No. It can follow any kind of turn, but it must come after everything that was already sent.

**What is a turn-scoped message?**
It is a system message that stops rendering once a later user message is appended, which is called clearing. It needs `mid-conversation-system-clear-at-2026-08-21` in the `anthropic-beta` header.

```json
{"role": "system", "clear_at": "next_user_message", "content": "Summarize progress before continuing."}
```

**Can one message set effort or change tools and also clear itself?**
No. Turn-scoped messages are limited to text. They cannot include `output_config`, `tool_addition`, or `tool_removal`; send those in a separate system message without `clear_at`. The `cache_control` field is barred too, so place a cache breakpoint on the last block of the preceding user turn.

**Can a cleared message be deleted or refreshed?**
It cannot. Every later request must contain it byte-for-byte as first sent. On models with preserved thinking, dropping or rebuilding it makes later thinking blocks fail the prefix check, and the request can get a 400 error. A cleared message adds no input tokens to usage.